# Glossary: the wait tool in a Claude async tool loop

These terms apply to async tools on the Claude Messages API, on models that support them. The code comes from Anthropic's Python tutorial program.

**Wait tool.** A tool that Claude can call to wait for background work. The program declares it last in `tools`, with `MAX_WAIT_SECONDS = 600`:

```python
{"type": "wait_20261101", "name": "wait", "max_wait_seconds": MAX_WAIT_SECONDS}
```

**Late result.** The final `tool_result` of a call that was first answered with `"status": "running"`.

**Hold.** The period during which the application leaves a `wait` call unanswered. Two conditions must both be true: `wait` is the only tool in the response, and an async call is running. With nothing running, the answer goes out at once. With another tool in the response, all calls are answered at once, because holding would delay that tool's first result.

**Hold limit.** The longest a hold may last, in seconds. It is 0 unless every call is a wait call. Then it begins at 600 and each integer `timeout_seconds` input can lower it:

```python
limit = 0
if all(call.name == "wait" for call in calls):
    limit = MAX_WAIT_SECONDS
    for call in calls:
        timeout = call.input.get("timeout_seconds")
        if isinstance(timeout, int):
            limit = min(limit, timeout)
```

**Release.** The end of a hold. It happens when a running call finishes or when the limit passes. The wait answer and the late results, if any, share a single message.

**Wait answer.** A plain `tool_result` that carries no `status` field. Its content is "A result arrived." when late results are ready, "No news. The wait ended after {held_seconds} seconds." when calls are still running, and "No call is running." otherwise. The program measures `held_seconds` with `time.monotonic()`.